**FastMCP and MCPServer in the MCP Python SDK**

`FastMCP` is the name of the server class in version 1 of the Model Context Protocol (MCP) Python SDK. Version 2 of the SDK renamed it to `MCPServer`. As a result, this version 1 import fails when version 2 is installed:

```python
from mcp.server.fastmcp import FastMCP
```

Code that is written around `FastMCP` runs on version 1, which a project gets by installing `"mcp[cli]<2"`.